**Q: Late results for async tools on the Claude Messages API: any required block order?**

Yes. Put the results first and everything else after them. A late result is a `tool_result` block that you send for an async call after you already answered that call with a running result. Other content, such as text or an image, has to follow it:

```text
user message
  1. tool_result  (late result)
  2. text
```

With the order reversed, the Messages API returns a 400 `invalid_request_error` whose message contains `` `tool_result` blocks must come before other content ``. The rule extends past the message boundary: the API merges consecutive `user` messages, so content in a `user` message directly ahead of the late result breaks the order too.